Magnific Agent, powered by Claude, scored 88.9 out of 100 in the first round of Magnific's blind human evaluations of creative tasks. That was 22.6 points above the 66.3 scored by Magnific's previous setup, and ahead of the 76.7 scored by other creative agents on the market. In the latest round the panel was stricter, and it still placed the Claude-powered agent first, at 83.7 against 81.9 and 77.1.